**Q: My English is so-so. I assume I can write to Claude in Indonesian when using Invezgo, and still ask about the big indexes?**

Yes. According to its listing in the Claude marketplace, the Invezgo connector accepts questions in plain English or in Bahasa Indonesia. The listing says that answers are backed by real market data for every stock listed on the Indonesia Stock Exchange (IDX), which Indonesian investors call saham, and for every index. Two indexes are named as examples: IHSG/JCI and LQ45. So a question about an individual IDX-listed share and a question about IHSG or LQ45 both fall within what Invezgo says it covers, in either language.